**Our client library strips thinking before resending history, and the Claude API prefix test passes every time. So we're safe?**

That pass carries no information. The prefix check only examines thinking blocks that are sent back, and your code removes all of them. A clean run, meaning no error and no `input_transformations` entry with reason `prefix_binding_mismatch`, vouches only for the blocks that were checked in the sessions you ran. It is equally empty in three other cases: the session never produced a thinking block, the model doesn't have preserved thinking, or the request lacked the `thinking-binding-controls-2026-08-01` beta header and the model might let failing blocks through without an error. Even a meaningful pass says nothing about sessions you didn't exercise.